A pre-registered floor is the pass mark for an eval-driven search that lowers a Claude app's cost by testing cells, each cell being one model tier at one effort level. The team writes the mark down before round 1 and records the reason for choosing it. The baseline's best repeat, meaning the highest score the existing setup reached across its repeated eval runs, is one example of a suitable value. The baseline mean, read off once results are already in, must never serve as the floor.